When a vendor bill, invoice, statement, or receipt above the owner's threshold lands in the inbox, Anthropic's Small Business plugin has a route for getting its line items extracted and coded, the entry staged, and a payment run proposed for separate approval. The inbox-manager skill spots the email and passes it on, and the skill that does this work is `ap-processor`. In the worked example for Okonkwo Mechanical, Ferguson Enterprises invoice #88214 for USD 1,847 takes this route.